**Our MCP box runs several services, and I want agents to reach just ports 8443 and 9443. How should I write that for a self-hosted Claude Managed Agents server?**

Give `mcp.allowed_hostnames` one `host:port` entry for each port: `tools.example.com:8443` and `tools.example.com:9443`. Each of those entries opens only the port that it names.

Don't add plain `tools.example.com` beside them, for two reasons. In this list, a hostname written alone allows every port on that MCP host, which defeats your goal. The server also refuses to start when one host appears both bare and with a port. Pick a single form per host. After the edit, restart and confirm that the server came up. On Docker Compose, `docker compose ps cma-server` should show `healthy`, since the restart command succeeds even when the server can't start.